**`prompt_template_str` in the LlamaIndex structured output example**

`prompt_template_str` is the prompt template that the Claude Cookbook notebook "Multi-modal" (March 2024, Python) gives to LlamaIndex's `MultiModalLLMCompletionProgram`, a program that produces Pydantic output from an image. The template requests the stock information shown in the image, restricts the answer to a single fund, and closes by requiring JSON that corresponds to a Pydantic schema.

```python
prompt_template_str = """\
Can you get the stock information in the image \
and return the answer? Pick just one fund.
Make sure the answer is a JSON format corresponding to a Pydantic schema. The Pydantic schema is given below.
"""
```